Suppose someone has left the team and should no longer be part of your Anthropic organization. Removing them is a member operation in the Claude Admin API, alongside listing and updating members. From a terminal, the commands are `ant beta:organization:users list|update|remove`, and on this list `--limit` caps the number of results:

```bash
ant beta:organization:users list --limit 10
```

SDK releases from August 26, 2026 on offer `remove`, `update` and `list` under `client.beta.organization.users` (Python spelling). The REST path behind them is `/v1/organizations/users`.